**Q: We collect OpenTelemetry data from Claude Code. Any event that shows when a tool call got blocked?**

Yes, since Claude Code 2.1.307. That release added an OpenTelemetry event named `claude_code.safety_event`. One is emitted for each tool call that was stopped, prompted or sent back, so it covers more than outright blocks.

The mechanisms that can trigger it are five: a permission rule, auto mode, a safety check, a hook, or the sandbox. If any of these stops a tool call, raises a prompt about it, or sends it back, Claude Code records a `claude_code.safety_event`. Filtering your telemetry on that event name gives you those interventions, call by call.